**The previous board deck as context for Claude Cowork**

Last quarter's board deck is optional context when Claude Cowork builds a new one from connected tools. The user drops it in with the local files that Claude can access through Claude Desktop. Claude picks up the structure the board has already seen and keeps the metrics comparable quarter over quarter, which provides continuity between the two presentations.